Lena, a sales manager, asks her company's assistant to pull records from an outside tool, and the task stalls. The tool's server wants someone to sign in first. Diego, who built the assistant, needs to know how his app learns about this and whom it should ask.

In Claude Managed Agents (beta) on Amazon Bedrock, the session event stream sends an `agent.mcp_elicitation` event for this case. It means an MCP server cannot finish a tool call until a person acts, for example by signing in or giving consent at a link. MCP's name for such a request is an elicitation.

The person meant is a specific one: whoever signed in through an identity provider and created the session. That person appears as the `person_actor` in the session's `created_by`. Lena created this session, so Diego's app shows the request to Lena.